An amount is what actually moved: that is the reasoning Orla offers for locking certain fields of a recorded transaction. The locked fields are the amount, the date and the account, and the lock applies to anyone, not only to Claude working through a connection. The rule belongs to Orla, the bookkeeping service at orla.finance, and is stated in the listing for its Claude connector.